**Getting the full cost of a Managed Agents session, advisor included**

One figure for everything a session consumed does not require summing threads. The Claude Managed Agents beta keeps an aggregate on the session that covers the working model's tokens and those of any advisor model it consulted. This Python SDK snippet prints the token totals and converts the cost from cents to dollars for an existing `session`:

```python
from decimal import Decimal
import anthropic

client = anthropic.Anthropic()
BETAS = ["managed-agents-2026-04-01"]
total = client.beta.sessions.retrieve(session.id, betas=BETAS).usage
print(total.input_tokens, total.output_tokens)
print(f"${Decimal(total.list_cost.amount) / 100:.2f}")
```

The aggregate is the `usage` returned by `client.beta.sessions.retrieve`.